`pauseCloudRecording()` and `resumeCloudRecording()` are a pair of methods on the recording client in the Zoom Video SDK for Web, the object returned by `client.getRecordingClient()`. The first pauses a cloud recording and the second resumes it. Both are awaited and called without arguments in the Zoom plugin's recording guide:

```javascript
// Pause
await recordingClient.pauseCloudRecording();

// Resume
await recordingClient.resumeCloudRecording();
```